**Claude Opus and gaps in required parameters**

Claude Opus models, Claude Opus 5.6 among them, are much more likely to recognize that a user's prompt lacks the information for a required tool parameter and to ask the user for it. A required parameter is one listed under `required` in a tool's `input_schema` in the Claude API, such as `location` for a `get_weather` tool. Treat the asking as a tendency. It isn't guaranteed, especially with more ambiguous prompts and less capable models.